Before any Python code can call the Claude API through Anthropic's SDK, the project needs a folder, an active virtual environment and the library itself. Make the folder and move into it:

```bash
mkdir claude-quickstart && cd claude-quickstart
```

Then create the environment in `.venv` and switch it on:

```bash
python3 -m venv .venv && source .venv/bin/activate
```

With the environment active, pip adds the Anthropic Python SDK, whose package name is `anthropic`:

```bash
pip install anthropic
```